A conversation-level cap does not exist in the Claude API's beta advisor tool, through which an executor model consults an advisor model. Build one client-side: count advisor calls and remove the tool from `tools` at your ceiling. The API keeps the historical `advisor_tool_result` blocks, so they need no stripping, and the model cannot call the advisor in that request. Remove the tool only when no advisor call is pending, and keep sending the `advisor-tool-2026-03-01` header. A history with thinking blocks can produce a 400 error unless `thinking.block_binding.prefix_mismatch_behavior` is `"drop_block"`.